Section 11 of the GNU General Public License v3.0 addresses someone who conveys a covered work knowingly relying on a patent license, meaning an express commitment not to enforce a patent. It applies when the Corresponding Source (the work's source code) is not available for anyone to copy, free of charge and under the License, through a publicly available network server or other readily accessible means. That party must (1) make it so available, (2) arrange to give up the patent license's benefit for this work, or (3) extend the patent license to downstream recipients. THIRD_PARTY_NOTICES.md in anthropics/skills reproduces the clause for FFmpeg 7.0.2.